In Claude Managed Agents (beta), `agent.custom_tool_use` is the event that an agent emits when it calls a custom tool. A custom tool is one that your own code executes. Once the event is emitted, the agent waits. It continues when a matching `user.custom_tool_result` event arrives carrying the output that your code produced for that call.